**Q: We're on a Claude Team plan. Can I give Cyber Verification Program access to just our three security engineers, and can they get the red team tier?**

On a Team plan, neither works that way. Team plans get only Defense Access in Anthropic's Cyber Verification Program (CVP), and that access applies to every user. Pro, Max, and Ultra plans are also limited to Defense Access and are for individuals. All three tiers (Defense Access, Red Team Access, and Specialized Access) are available on Enterprise plans and in Claude Console (API). Those two also let you decide who has access: on Enterprise your admin assigns it by role, and in Claude Console your admin assigns it by workspace.